The same piece of work can be handed to more than one thread during a workflow run, the execution of an agent-written program in Claude Managed Agents (beta). A tool that updates a record might therefore be invoked a second time for one task, and it should be built so that the repeat is safe. Handling these threads is otherwise familiar: listing, reading and streaming work as they do for any child thread. Your client answers the threads' tool calls from the session's own event stream, called the primary stream.